Dr. Okafor studies conversation and has a Linux program in her sessions. She wants raw sound in two forms: the whole room blended together, and each speaker separately. She found per-person video on the user object and expected audio to sit beside it, but there is no audio pipe there.

The Zoom Video SDK for Linux delivers raw audio through the audio helper instead of a user pipe. According to the Zoom plugin in anthropics/knowledge-work-plugins, she subscribes once on the helper:

```cpp
IZoomVideoSDKAudioHelper* audio = sdk->getAudioHelper();
audio->subscribe();  // For raw audio callbacks
```

The callback she implements decides what she handles. `onMixedAudioRawDataReceived()` gives the mixed audio of the session, and `onOneWayAudioRawDataReceived()` gives per-user audio. Both forms start from the same `getAudioHelper()->subscribe()` call.